# Trial notes: two web systems headed for Python and FastAPI

Among the public codebases used to exercise the code-modernization plugin for Claude Code during its development, two shared a target of Python and FastAPI: osCommerce and AWStats. The runs were headless, and the tester made each decision that belongs to a person.

## osCommerce (PHP 5, about 44,000 lines)

- **Analysis:** 97 business rules, of which 26 were critical, and a plan in six phases.
- **First slice:** the product page. It passed 17,957 tests, and 17,727 comparison cases against the real PHP files came out identical.
- **Architecture review:** two high-severity problems, both fixed. Expired specials were still displayed, and a page request held a database write lock.
- **Independent verification:** PROVEN, the plugin's top verdict, with 14 new inputs matching the real PHP.

## AWStats (Perl, about 43,000 lines)

- **Analysis:** 88 rules, only 2 of them critical.
- **Plan:** six phases, with replacing AWStats by an existing product left open as the alternative.
- **Security scan:** 48 confirmed findings, 9 rated high. An optional module that runs as root accounted for 7 of the high ones. The scan rejected 14 of 62 findings as false positives.

## Cautions on the counts

The plugin's README warns that a second run of a command can give different totals, so these figures are typical and not exact. The osCommerce security scan illustrates the spread: it reported 48 confirmed findings once and 52 another time. Certain runs in the same series also stopped short because the test machine refused to execute freshly compiled programs and its package index refused installs. In those cases the plugin named the obstacle and left it in place.